Four session status webhooks in Claude Managed Agents (beta) follow a session's state. `session.status_run_started` fires at every transition to `running`. `session.status_idled` means the agent awaits input, such as a tool permission approval or a new user message. `session.status_rescheduled` means a transient error occurred and the session is retrying automatically. `session.status_terminated` means the session ended, through an unrecoverable error or because it was archived.